**How do I tell whether a response can be resumed?**

*I was going to resume whenever the resumption type isn't `unavailable`. Good enough for Resumable Messages?*

Flip the test and look for `available`. Once Resumable Messages (beta, Claude API) is enabled, each response carries `stop_details`, and a resumable turn has this in `stop_details.resumption`:

```json
{"type": "available", "token": "..."}
```

Ruling out `unavailable` misses cases. A refusal can return the type `available_on_other_model`, and more types may be added later. An exact match on `available` stays correct in both situations. When a response has no `available` token, read `stop_reason` to decide the next step.